**SAPUI5 MCP Server (Claude marketplace plugin)**

SAPUI5 MCP Server is a plugin listed in the Claude marketplace. It provides an MCP server for SAPUI5/OpenUI5 development, so its scope covers both SAPUI5 and OpenUI5. The listing names three kinds of use for it: creating and validating apps, accessing API docs, and getting development guidelines. In the listing's own words, it is an "MCP server for SAPUI5/OpenUI5 development." The plugin's marketplace page carries an "Add to Claude" link.